**Seeing which plugins an organization installs and invokes**

An administrator who wants one day's plugin installs and invocations across an organization needs an API key carrying the `read:analytics` scope. With that key, the Claude API returns a row for each plugin, ordered by plugin name and split into pages. The numbers span Claude Code, Cowork, and Chat and Cowork unified (the Cowork features that run inside claude.ai chat). The call that provides them is Get Plugin Usage, `GET /v1/organizations/analytics/plugins`.